**Finding out who created a service account's workspace membership**

The actor behind a workspace membership is recorded as a tagged ID with either a `user_...` or an `svac_...` form, the latter being the tag that service account IDs carry. The value may also be null. In the beta Claude API, this information sits in `created_by_actor_id` on the `BetaServiceAccountWorkspaceMember` object, the response of `POST /v1/organizations/service_accounts/{service_account_id}/workspaces` (Add Workspace To Service Account).